Halfway through a script that audits his company's Claude organization, a developer at a car-rental comparison site is stuck on two separate questions. First, how should the script authenticate? Second, how does it get through a long list of results, and what exactly does each call accept and return?

The script uses the Claude Platform Admin API, the interface for organization management, and the two questions have two different pages.

- The guide, at `https://platform.claude.com/docs/en/manage-claude/admin-api.md`, covers authentication and SDK/CLI usage. It answers the first question.
- The reference, at `https://platform.claude.com/docs/en/api/admin.md`, covers endpoint parameters, responses and pagination, meaning how results are retrieved page by page. It answers the second.

A workable order is the guide for getting a first call through, then the reference for each endpoint's details.